With no permission policy set through the beta Claude Managed Agents API, a call to an MCP tool pauses until you approve it, while agent toolset calls and custom tool calls go unchecked. The difference comes from the defaults: MCP toolsets start on `always_ask`, and the other two groups start on `always_allow`. Toolsets on Amazon Bedrock follow separate defaults for agent and MCP tools.